**Why a flagged message may not be found**

A message can be flagged by Anthropic and still fail to come back from the Claude API's beta Compliance API. This may happen when the message is outside the organization of the credential making the call, or when it belongs to a user profile or Workspace of your end customer. Get Review Item (`GET /v1/compliance/review/items/{item_id}`) may report these cases with status 404, the same status it uses for a nonexistent message, an unflagged message, or one that the credential can't read.